**Questions from a first Claude Code Desktop WSL session**

A WSL session is a Code tab session in Claude Code Desktop that runs inside a WSL 2 distribution on Windows.

*My prompt box isn't in the middle of the window. Where do I pick a distribution?*
Start a new session in the Code tab and open the environment selector. You'll find it under the prompt box, or above it if you have the earlier layout. Installed WSL 2 distributions appear under **WSL**.

*Why is startup slower than usual?*
Claude has to set up inside a distribution the first time you run a session there, so that first session takes a little longer.

*Why does the folder picker show Linux paths?*
The session opens in the distribution's home directory, and the picker browses within the distribution. Project paths look like `/home/you/project`.

*I already trusted this folder. Why am I seeing the workspace trust dialog?*
The dialog shows on the first session in a folder, and trust is recorded for a distribution and folder together. Approving a folder in one distribution doesn't approve it in a different distribution, or at the same path on Windows.

*The integrated terminal is missing. Which setting enables it?*
No setting does. A WSL session may come without the integrated terminal, without connectors, or without both, and settings can't switch either on for it. If you use a Claude account, update Desktop.